The sector-overview skill from Anthropic's anthropics/financial-services repository includes a Competitive Dynamics part within its Competitive Landscape step. It raises three questions. The first is how companies compete, with price, product, service and distribution as the listed bases. The second is who is gaining or losing share and why. The third concerns the disruption risk that comes from new entrants or adjacent players.